Why would a streaming Claude API call show a blank screen for its first seconds? A likely reason is that the model is thinking before it answers, and the answer text has not begun. What the user receives during that stretch is adjustable. The control is the `display` field on the thinking configuration, which decides what streams while the thinking is under way. Which values it accepts, and which one is the default, varies with the model.